**An empty search is not a missing document**

When a document search comes back with no results, all it establishes is that the item was *not found by search*; the document may still exist. So any item reported absent from a supplier quote package names the search that came up empty, alongside the item itself, its importance and the place it ought to have come from. Claude for Manufacturing's supplier-quote-request skill collects these entries in its missing-items list.